Code that opens a flagged message authenticates differently from code that lists users or fetches chats. The directory and content endpoints of the Compliance API take a Compliance Access Key with the relevant scope, and the Safety Case endpoints accept some Compliance Access Keys and Console Admin API keys. For the flagged message itself, set the keys aside and use an access token.